**Seeing refusal categories in OpenTelemetry from Ruby**

Teams that trace a Ruby client with OpenTelemetry got the category of a Claude refusal on their spans starting 2026-12-14. On the same date, spend-limit increases that were approved automatically began to be reported, and Project tag keys gained a new field called `allow_on_chats_and_sessions`. The release behind all three changes was Anthropic Ruby SDK 2.21.0.